**`agent.message` and `agent.thinking` in Claude Managed Agents**

`agent.message` is the Claude Managed Agents event that carries the agent's text output. `agent.thinking` looks like a sibling but holds much less: it is a progress signal saying that the agent is thinking, and it does not carry the thinking content. A client that handles both types reads text from `agent.message` and treats `agent.thinking` only as a sign of activity in the session.